**Q: If the StockPilot agent writes "could be ~3×" in its explanation of a promo forecast, isn't the lift covered even though the quantity field holds the normal average?**

It isn't. That combination is exactly what the `forecasting` skill in Anthropic's StockPilot workshop labels "the failure mode to avoid": stating the promo lift in prose ("could be ~3×") while the returned `forecast_qty` is still the un-lifted baseline mean. The `forecast_qty` field is the forecast quantity that gets fed into StockPilot's reorder-policy skill along with `confidence` and `flags`. The skill's instruction on this point is "Anchor the *number*, not just the narrative."